The Savri Claude Connector gives Claude three tools for properties and three for conversion goals in Savri, a web analytics platform. The property tools are `savri_list_properties`, `savri_create_property` and `savri_delete_property`. For conversion goals, the connector provides `savri_list_goals`, `savri_create_goal` and `savri_delete_goal`. Each group of three follows the same pattern of list, create and delete.